**We're switching our app to another Claude model. Can the hill-climbing workflow help with that, or is it only for boosting quality?**

A model move is one of four goals that `/claude-api hillclimb`, the loop of editing an app and re-running a fixed eval, can pursue:

- Raise the headline metric. This is recommended when the eval is new and the score has obvious room.
- Cut cost per request while the headline metric stays within noise of baseline.
- Cut latency under that same constraint.
- Move to another model and recover the headline metric on it.

Yours is the last one. The loop behaves differently for each goal, so the goal is agreed first, before deciding which part of the app to change.